**Q: My understanding is that the Claude Cookbooks RAG guide starts from zero and also shows how to measure the results. Is that right?**

That is correct. "Retrieval Augmented Generation with Claude", in the `capabilities` directory of anthropics/claude-cookbooks, shows how to enhance Claude with domain-specific knowledge using retrieval-augmented generation (RAG), in which relevant material is retrieved and passed to the model. The guide demonstrates three things: building a RAG system from scratch, optimizing its performance, and creating an evaluation suite. According to the Capabilities README, readers learn how techniques like summary indexing and re-ranking can significantly improve precision, recall, and overall accuracy in question-answering tasks.